A Gradle or Maven build that lists only the main Anthropic Java library is not yet set up for Claude Platform on AWS, whose SDK client is in beta. Java needs a pair of dependencies under the `com.anthropic` group ID. The first is `anthropic-java`, and the companion that must sit beside it, shown here in Gradle at version 3.27.0, is `anthropic-java-aws`.

```kotlin
implementation("com.anthropic:anthropic-java:3.27.0")
implementation("com.anthropic:anthropic-java-aws:3.27.0")
```